**Why progress percentiles can differ from the final figures**

During a multi-process load test in the MCP Inspector CLI, the p50 and p99 on a progress line come from whichever worker is slowest, so they may not match the end result. The closing summary is exact, assembled from all workers' histograms, counts and errors as though one recorder had seen every call, and it is what thresholds and baselines judge. Calls from the processes are evenly interleaved, with `{{seq}}` and `{{worker}}` values unique throughout. A `"workers": n` entry marks such a summary as the product of `--load-workers`.